`expansion-kickoff`, the skill in Anthropic's employment-legal plugin (claude-for-legal repository) that starts an international expansion project, ends by having Claude write a tracker file. On completion, Claude creates a YAML file for the country at this path, where `[slug]` is a placeholder for the country:

```
~/.claude/plugins/config/claude-for-legal/employment-legal/expansion-[slug].yaml
```

There is one such file per country, and it is the persistent tracker that the skill produces.